To follow changes in caption status, an app built on the Zoom Video SDK for Web listens for a payload in which only the boolean `autoCaption` is not marked optional. The strings `language` and `sessionLanguage`, the number `lang` and the boolean `translationStarted` may each be absent. Note that `language` and `lang` are separate fields with different types. The Zoom plugin in the anthropics/knowledge-work-plugins repository lists this event as `caption-status`.

```javascript
client.on('caption-status', (payload) => {
  console.log(payload.autoCaption, payload.translationStarted);
});
```